**`user.tool_result` and `agent.tool_result` in Amazon Bedrock thread events**

`user.tool_result` and `agent.tool_result` are two event types that can each carry the result of a built-in tool call in the beta Managed Agents API for Amazon Bedrock. Client code must handle both. The rule applies to List Session Thread Events and to Stream Session Thread Events:

```
GET /anthropic/v1/sessions/{session_id}/threads/{thread_id}/events
GET /anthropic/v1/sessions/{session_id}/threads/{thread_id}/stream
```

The first path lists a session thread's events and the second streams them.